# Design note: how price and token count change on Claude Sonnet 5.6

Spending depends on both the price of a token and the number of tokens. A migration to Claude Sonnet 5.6 can move the two in the same direction or in opposite ones.

| Starting model | Price per token on Claude Sonnet 5.6 | Tokens for the same text |
| --- | --- | --- |
| Claude Sonnet 4.6 | Lower | About 30 percent more |
| Claude Sonnet 4.5 | Lower | About 30 percent more |
| Claude Sonnet 4 | Lower | About 30 percent more |
| Claude Haiku 4.5 | Higher | About 30 percent more |

For the three Sonnet models, a cheaper token meets a larger count, so an estimate needs both numbers. A text that measured 10,000 tokens would come to roughly 13,000. From Claude Haiku 4.5 (`claude-haiku-4-5`), rate and count both rise. From Claude Haiku 5.5 (`claude-haiku-5-5`), the price per token is also higher.

Request changes belong in the plan as well. Relative to the four models in the table, Claude Sonnet 5.6 always thinks, including on requests that don't ask it to. Thinking budgets, sampling parameters (`temperature`, `top_p`, `top_k`), and forced tool use (tool choice `any` or `tool`) all produce errors. Code from Claude Sonnet 4.5 (`claude-sonnet-4-5`), Claude Sonnet 4 (`claude-sonnet-4-20250514`), or Claude Haiku 4.5 must also drop prefill, a prewritten final assistant turn. Claude Sonnet 4.6 (`claude-sonnet-4-6`) doesn't have prefill among its changes.

Workloads from Claude Haiku 5.5 face a different list: thinking can't be disabled on Claude Sonnet 5.6, and both forced tool use and edits to earlier turns return errors.